Creating an MCP tunnel with the Anthropic Go SDK began returning the one-time relay `token` in the create response as of release 1.77.0, dated 2026-09-30. MCP tunnels were a beta feature in that release, which also added a read-only object to `Tunnel` under the name `transport`.